**I'm writing a little helper that turns a dollar figure into a Claude Managed Agents session budget. What format does the amount need to come out in?**

Convert dollars to cents, then emit the result as a quoted integer. The `max_list_cost.amount` field counts minor currency units and travels as a string of digits, with no decimal point. Use these two pairs as test cases: $25.00 becomes `"2500"`, and $40.00 becomes `"4000"`.

```json
"budget": {
  "type": "limit",
  "max_list_cost": { "amount": "4000", "currency": "USD" }
}
```

Skipping the conversion is the bug to watch for, since `"40"` would mean forty cents. Your helper can hard-code `"currency": "USD"`, because session budgets in the `managed-agents-2026-04-01` beta accept no other currency.